"I could see the scan results yesterday, and now I can't," a developer tells the team's administrator. Two explanations are plausible: the developer's own access was taken away, or the project stopped being shared with everyone.

The Compliance API separates these cases for Claude Code Security scan projects. Its activity feed records `claude_code_security_scan_project_member_updated` when a person's access to a scan project is granted, changed or revoked. It records `claude_code_security_scan_project_visibility_updated` when the project is shared with the organization or made private. The administrator asks for both through the `activity_types[]` filter:

```http
GET /v1/compliance/activities?activity_types[]=claude_code_security_scan_project_member_updated&activity_types[]=claude_code_security_scan_project_visibility_updated
```

A member activity points to a per-person change, while a visibility activity points to the sharing switch. The `activity_types[]` filter can't be combined with `exclude_activity_types[]` in one request.